**Deny rules and two silent changes after 0.17.0**

Deny rules in your own services can stop applying, with no error, when you upgrade self-hosted Claude Managed Agents from 0.17.0 or earlier. Two changes cause this. Moving an identity provider's `issuer_url` from HTTP to HTTPS leaves rules on the old URL matching nothing, and the new format of the agent token `sub` claim does the same to rules written for the old format. Add the HTTPS URL to every URL-matching rule. For agent tokens, match on `agent_id`, and add `iss` if the service trusts several issuers.